"Would your scoring even recognise a protein that is known to bind this target?" a project lead asks his computational team before approving a shortlist.

Section 1 of the Binder Gauntlet back-tests page (binder-gauntlet/backtests.md in Anthropic's anthropics/life-sciences repository) addresses that question. It ran known binders and non-binders, 26 public sequences in all, through the same structure-prediction screen against the public PD-L1 sample target. This corresponds to Part A3 of the `binder-gauntlet` skill, "controls through the identical protocol", carried out at a larger scale than a design session would afford.

The lead should note one gap. An A3 item, a decoy *target* of PD-L1's fold class, is not covered on the page. All the numbers there are computed; none is a binding measurement.